**`forceLoginOrgUUID` in Claude Code managed settings**

`forceLoginOrgUUID` is a Claude Code setting that an administrator places in managed settings to require claude.ai logins from specific organizations. With it set, first-launch setup shows the login prompt whether or not the user's account belongs to one of those organizations. The user has to log in with an account in a required organization. A user who has no such account should ask the administrator to add them.